**Quick one: is bucket-wide S3 access OK for our EFS reviewers?**

Don't grant it. For a customer-owned Amazon S3 bucket under Enterprise Frontier Safeguards (EFS, in beta), your team's S3 permissions should cover only `transcripts/` and the four review prefixes: `review-cases/`, `review-responses/`, `review-summaries/`, and `review-notices/`. Leave every other prefix out.

You add these permissions in the IAM policies of your own users. The resources that the Claude Console's setup file creates stay exactly as they are, so there is no need to touch them to let a reviewer in. To keep listing scoped as well, put an `s3:prefix` condition on `s3:ListBucket` that restricts it to those same five prefixes.